Tenants using a housing co-op's help bot want to see where in the house rules an answer comes from. The developer has been adding "quote the rulebook" to the prompt and typing the document's name there too.

When the rulebook is stored through Claude Platform's Files API, the `document` content block that references it can carry both settings. The `title` field names the document, and `citations: { enabled: true }` turns on citations for it. In TypeScript:

```typescript
const content = [
  { type: "text", text: "Can I keep a bicycle in the hallway?" },
  {
    type: "document",
    source: { type: "file", file_id: uploaded.id },
    title: "House Rules",
    citations: { enabled: true },
  },
];
```

This array becomes the user message's `content` in `client.messages.create`. The `uploaded.id` value comes from `client.files.upload`, which needs SDK 0.119.0 or later and no beta header.